**Five-minute and one-hour cache lifetimes in Claude Desktop on 3P**

An administrator reading LLM gateway traffic from third-party (3P) Claude Desktop may find a request that asks for a five-minute cache lifetime on the conversation and a one-hour lifetime on the system prompt and tools. That mix can come from a run started by a scheduled task's schedule, in version 19.28495.1 or later. Otherwise, the `cache_control` breakpoints of the Claude tab's main conversation request one hour, which appears in the request as `"ttl": "1h"`.